A client-service associate has a performance report the advisor pasted in, and it shows an index return that nothing links to this particular family. She asks whether that index belongs in the comparison. The drift-analysis template of the portfolio-rebalance-review skill, part of Anthropic's Claude for Financial Advisors plugin, keeps it out.

The Performance line reports QTD (quarter to date), YTD (year to date), 1-year and 3-year returns net of fees against the assigned benchmark, as the system or report supplying them states them. A report the advisor uploaded or pasted counts as a supplier. When that supplier does not tie a benchmark return to the household, the template writes "— pending assigned benchmark" in its place. When nothing connected or supplied gives performance at all, the line reads "— pending [system]", with the bracket standing for the system concerned.